Support staff at a tax-form explainer site want each log line to show the HTTP status and headers next to Claude's answer. The developer's Go code only sees the parsed message, so he has been running a local proxy to peek at the traffic.

The Anthropic Go SDK hands over the raw HTTP response through the request option `option.WithResponseInto()`. Declare an `*http.Response` variable and pass its address after the params in `client.Messages.New()`. Handle the error first, then read the fields.

```go
var response *http.Response
message, err := client.Messages.New(context.TODO(), anthropic.MessageNewParams{
	MaxTokens: 1024,
	Messages: []anthropic.MessageParam{
		anthropic.NewUserMessage(anthropic.NewTextBlock("What is a tax deduction?")),
	},
	Model: anthropic.ModelClaudeOpus5_6,
}, option.WithResponseInto(&response))
if err != nil {
	panic(err)
}
fmt.Println(response.StatusCode, response.Header)
fmt.Printf("%+v\n", message.Content)
```

The typed `message.Content` remains available, so one call yields the answer, `response.StatusCode` and `response.Header`. The proxy can be removed.